`Definition` and `Run` are the two key members of `BetaRunnableTool`, the type used to define tools for the beta tool runner in the Anthropic C# SDK. `Definition` holds the tool's JSON schema. `Run` is a delegate, and it executes when Claude calls the tool.

```csharp
var getWeatherTool = new BetaRunnableTool
{
    Name = "get_weather",
    Definition = new BetaTool
    {
        Name = "get_weather",
        Description = "Get the current weather in a given location.",
        InputSchema = new InputSchema
        {
            Properties = new Dictionary<string, JsonElement>
            {
                ["location"] = JsonSerializer.SerializeToElement(
                    new { type = "string", description = "The city and state, e.g. San Francisco, CA" }
                ),
            },
            Required = ["location"],
        },
    },
    Run = (toolUse, _) =>
    {
        var location = toolUse.Input["location"].GetString();
        return Task.FromResult<BetaToolResultBlockParamContent>(
            $"Weather in {location}: 20°C, sunny"
        );
    },
};
```